**When logging out and back in fixes a 401**

Logging out of the Claude for M365 add-in and signing in again helps with a 401 error in cases such as these. One is new connection details: the IT team issued a new token, key, or URL that a bootstrap endpoint can't apply for the user. Another is Google sign-in with `gcp_base_url` on Vertex AI, when the gateway's policy allows the user and the error continues, since a new sign-in gets a new Google token. Logging out deletes saved Outlook conversations.